A support bot for an airline booking site tells a traveler a baggage fee that has since changed. It runs Claude Sonnet 5.5 and has a web search tool, yet the logs show no search was made. The system prompt contains a line added to save money: "minimize tool calls."

On chat and knowledge-work tasks, Claude Sonnet 5.5 sometimes relies on its training knowledge when a web search would have caught a changed detail, such as what is allowed, required, or charged. Research and support products feel this most, because their answers depend on current details. The first fix is to read through the prompt and remove wording that discourages tool use. "Minimize tool calls" is one example, and "only use tools when strictly necessary" is another. After that, add a system prompt instruction telling the model to check changeable specifics with the search tool.